**Q: My Claude Code `PostToolUse` hook adds a reminder after file reads, but when Claude reads several files in parallel it fires several times at once. How do I get one run that sees them all?**

Switch to `PostToolBatch`. `PostToolUse` fires once per tool, so parallel tool calls make it fire concurrently, with each run covering a single call. `PostToolBatch` fires exactly once with the full batch, after every call has resolved and before the next request to the model.

That makes `PostToolBatch` the right place for context that depends on the set of tools that ran. If Claude reads two files from the same module, one run sees both and can add one note. Keep `PostToolUse` for logic about an individual tool call.